Asana, the agentic work management platform powered by Claude, is available to buy through the Claude Marketplace. An organization that has an existing Anthropic commitment can apply it to the purchase. The marketplace listing for Asana offers a "Request to buy" option, and it asks buyers to contact the team to find the right path for their organization.